**Q: All our Claude traffic goes through an internal gateway. I was about to turn on `eager_input_streaming` for a file-writing tool. Any reason to hold off?**

Yes. That tool field makes the Claude API stream tool-input fragments as they are generated instead of buffering each parameter, but a proxy or gateway sitting in front of the API may reject it.

The sign to look for is a custom `base_url` in your client setup. When the code points at one, omit `eager_input_streaming` unless you have confirmed that the upstream is the real API. Without the field, your tool uses the buffered default: the API buffers and validates each parameter before emitting any `input_json_delta` for it, so a large file body arrives only after a silent gap on the stream.